The unified HIPAA configuration is a prerequisite for setting up Claude Science (beta) in a HIPAA organization. Members first back up their Cowork and Claude Code work, and then the Primary Owner applies the configuration. Applying it can't be undone. The organization loses Claude Tag, Claude Code Review, Claude Security and some other features, and zero data retention for Claude Code ends if the organization had it. An organization with zero data retention must first contact its Anthropic account team to request the configuration.